A recruiting platform has uploaded a dozen instruction packages for its Claude-based hiring assistant. The product manager asks which ones are actually being sent with requests, and a developer spends a morning hunting for an endpoint that reports usage counts.

Those packages are Agent Skills, uploaded through the Skills API (`/v1/skills`). Usage analytics are not currently available through the Skills API, so the search won't turn up such a report there.

The approach that fits is application-level logging. Each time the recruiting backend sends a Claude API request, it should record which Skills were included in that request. The team's own logs can then answer the product manager's question, for example by showing how often the interview-scheduling Skill was included compared with the job-description Skill. This logging supports the monitoring step of the Skill lifecycle, where usage patterns are tracked.